**The Anthropic account team and Google Cloud Storage moves**

Your Anthropic account team is the first contact when customer-owned storage on Google Cloud Storage needs to move to a different bucket. This holds for Claude workspaces on Enterprise Frontier Safeguards (EFS), which is in beta. The reason is a cap: Anthropic limits the number of buckets, so the conversation comes before the move.